**`client.count_tokens()` and `client.get_tokenizer()` in the Anthropic Python SDK**

`client.count_tokens()` and `client.get_tokenizer()` were legacy client methods that version 0.39.0 of the Anthropic Python SDK removed on 2024-11-04. The removal was a breaking change. At that time their functionality was replaced by a beta API that supports newer models and all content functionality, such as images and PDFs.

```python
# Removed in 0.39.0:
#   client.count_tokens()
#   client.get_tokenizer()
# Replacement named in that release (arguments omitted):
client.beta.messages.count_tokens()
```